A team lead who watches token spending hesitates to ask for a heads-up from a busy test-run session. She worries that asking will start extra work there and cost tokens.

In Claude Code (v2.1.236 or later in both sessions, same machine), Claude requests an idle notice, one signal when the other session finishes a turn with nothing queued or exits, through the `SendMessage` tool's `notify_when_idle` input. How it behaves depends on whether a message goes with it. Sent on its own, the subscription starts no turn and spends no tokens in the watched session, and if that session is idle already, Claude Code sends the notice immediately. Attached to a message, the order is fixed: Claude Code delivers the message first, and the notice comes later.